Right now, the only way a shipping-container lessor's developer tests a new bundle of Claude add-ons is to connect it for real and see what breaks. A check that runs before connecting would be better, and Claude Enterprise organizations have one in the Plugins API. Two endpoints check plugin marketplace content before the marketplace is connected:

```
POST /v1/organizations/plugin_marketplaces/validate_repository
POST /v1/organizations/plugin_marketplaces/validate_archive
```

The developer calls `validate_repository` for the team's Git repository and `validate_archive` for content packaged as an archive. Either can become a step in the build pipeline. Both require an Enterprise Admin API key, and the `read:plugins` scope covers marketplace validation even though these are `POST` requests.

Validation does not connect anything. After the content has been checked, someone still creates the marketplace and connects it to the repository in claude.ai.